Information about participants and media reaches the user interface of an Android Zoom Video SDK app as events. In the architecture given by the Video SDK skill of the Zoom plugin, a partner-built Claude plugin in Anthropic's knowledge-work-plugins repository, the destination of those events is the Android UI layer and their origin is the Zoom Video SDK itself. The architecture labels this return path "Participant/Media Events".